# Decision guide: which Claude Help Center article fits your concern?

The "Privacy and legal" collection of the Claude Help Center (support.claude.com) has several articles about raising a concern with Anthropic, finding a contact, or checking whether something is official. Choose by the nature of the concern.

| Your situation | Article to open |
|---|---|
| You think a user is infringing your copyright or other intellectual property | "I think a user is infringing my copyright or other intellectual property. How do I report it?" |
| You want to report, block or remove content from Claude | "Reporting, Blocking, and Removing Content from Claude" |
| You are looking for contacts on online safety | "Online Safety Contacts" |
| You are a user in the EU and want the designated point of contact | "Designated point of contact for users in the EU" |
| Your concern is about compliance with the Australian DIS Standard | "Report a Concern: Australian DIS Standard compliance" |
| You want to know which addresses Anthropic officially uses for marketing email | "Official Anthropic marketing email addresses" |
| You want information on unauthorized sales of Anthropic stock or on investment scams | "Unauthorized Anthropic stock sales and investment scams" |

Two of these articles are tied to a region. The designated point of contact is for users in the EU, and the DIS Standard article concerns an Australian standard. Intellectual property reports and general content reports are also handled in different articles, so pick the infringement article when copyright or another intellectual property right is the issue.